One squad at a ski-resort group maintains the lift-conditions assistant and would like to set up its own export of monitoring data. The squad asks for permission "just for our workspace," and the platform owner drafts a statement limited to that workspace's ARN.

That limit cannot be expressed for these operations on Claude Platform on AWS. An export target is a telemetry destination. `CreateAccountTelemetryDestination` authorizes `POST /v1/organizations/telemetry_destinations`, and `UpdateAccountTelemetryDestination` authorizes `POST /v1/organizations/telemetry_destinations/{id}`. Both are account-scoped: a workspace ARN on them has no effect, and the grant uses `Resource: "*"`.

The reach is wide, since a destination can export telemetry from every workspace in the organization, in every region. The two actions belong only with principals trusted with all of that telemetry. If the squad does not meet that bar, the platform owner keeps both actions and creates the destination on its behalf.